"Eligible" is the answer to two data handling questions about Claude's faster output speed. For HIPAA the status is eligible with no further detail given. For zero data retention it is also eligible, though restrictions apply to Covered Models. Both statuses refer to one listed endpoint: `/v1/messages`, the Messages API endpoint, when the request sets `speed: "fast"`. That setting opts the request into fast mode, which offers up to 2.5x higher output tokens per second on supported models.